**The Cafeteria connector for Claude**

Cafeteria gathers answers from young consumers, a group it calls Gen Next. The answers come in through short question sessions that take place in the Cafeteria app. The Cafeteria connector, listed in the Claude marketplace, makes that research available in Claude: brand and research teams that hold a Cafeteria account can use it to ask what young consumers think. The material it draws on consists of brand mentions, demographics and real responses from Cafeteria's Gen Next research.

One of the connector's capabilities is finding what is most mentioned for a topic. It returns ranked brands, products, people, shows and songs, and it reports two figures with them. One is the mention count and the other is the count of unique respondents, meaning distinct people. These rankings can be filtered by age, by gender and by US state.

Access to the research is limited by organization. A team can query only the responses that its own organization has access to. Using the connector requires a Cafeteria account, and sign-in uses OAuth, an authorization standard. Every query is scoped server-side to the tables that the user's organization is licensed for, so the limit is applied on the server rather than left to the wording of a request. Cafeteria's marketplace listing also states that results depend on two things: the data available to the organization and the filters that the user chooses.